Names like `block-dangerous-rm`, `warn-console-log` and `require-tests-before-stop` share three traits: they are written in kebab-case, they describe the rule, and they open with an action verb from the set block, warn, prevent and require. That is the naming convention for rules in the hookify plugin. The `/hookify` command places the chosen name into a file path, creating one `.claude/hookify.{rule-name}.local.md` file for each confirmed behavior.